A game studio has two agents: one triages player bug reports, and one edits the release build scripts. Both use Claude Managed Agents (beta) on Claude Models on Google Cloud (Anthropic managed). The developer put each agent in its own workspace inside a single Google Cloud project. She plans to grant a contractor an IAM role, expecting it to cover only the triage workspace.

That grant would reach further than she intends. Google Cloud IAM controls access on this platform, and an IAM role applies to every workspace in the Google Cloud project. The contractor's role would cover the build workspace as well as the triage one.

The boundary that works here is the project. She should keep the triage workload in one Google Cloud project and the build workload in another, then grant the contractor the role only in the triage project.